**Self-test: leaving the MCP tunnels research preview in Claude Enterprise**

**1. A research preview tunnel in claude.ai still works, but its page shows neither a Beta badge nor a Beta token. Does the organization have access to MCP tunnels?**
No. Such a tunnel keeps working, but research preview access doesn't carry over. Either marker would signal access; with neither, ask the Anthropic account team.

**2. The chart is a `3.0.0-alpha` release. What comes before creating a token?**
Contacting the Anthropic account team for the steps, which also applies before upgrading. Alpha values and image names differ.

**3. The old install ran without an IP allowlist entry. Can an install with a connect token do the same?**
No. The allowlist applies to connect tokens, so that install needs an entry. It doesn't limit where a research preview tunnel's token works.

**4. A tunnel marked "This is a beta tunnel" has been replaced. Which commands stop its old Helm install, named `mcp-tunnel`?**

```bash
kubectl -n mcp-tunnel scale deployment/mcp-tunnel --replicas=0
kubectl -n mcp-tunnel wait --for=delete pod --timeout=330s \
  -l app.kubernetes.io/instance=mcp-tunnel,app.kubernetes.io/component=gateway &&
  helm uninstall mcp-tunnel -n mcp-tunnel
```

**5. The wait times out. What next?**
Check `kubectl -n mcp-tunnel get pods` for a stuck pod, and only then rerun the commands.

**6. How does answer 4 change for Argo CD or `kubectl apply`?**
Both drop `helm uninstall` and the `&&` before it. Argo CD needs automated sync turned off first, and its Application is deleted once the pods are gone. With `kubectl apply`, the resources in the install's manifests are deleted from the cluster at that point.